"Connection failed" during sign-in to the Claude for Microsoft 365 add-in means the add-in has the organization's Enterprise Admin Console settings but can't connect to the provider. The admin asks the member to select "Copy error details" and send the text, then looks up that error. For a gateway, the admin also checks CORS, the cross-origin permission that must allow `https://pivot.claude.ai`, including the `authorization` header. A member who wants to enter another credential selects "Go back".